**Test-mode wrapper versus test user IDs against prod, for evaluating a Claude app. What does each one actually buy me?**

With test or mock user IDs, the runner hits your real production API or endpoint. You keep the real code path, and the activity is attributed to a test account, which keeps it isolated and easy to clean up afterward.

With a test-mode wrapper, you put a thin layer around the app's entry point and mock only the dependencies that touch production: DB writes, outbound emails and other external side effects. Everything else stays real, including retry logic, tool wiring and context assembly. The wrapper is the stubbing fallback, so keep it thin.

Pick the one nearest to production that you can safely run N times in a row.